**Q: To save money I set a tiny token limit on my impossible-schema test, and now it never reports `schema_enforcement_failed`. What gives?**

```json
{"type": "object", "properties": {"next": {"$ref": "#"}}, "required": ["next"], "additionalProperties": false}
```

The request can stop at your limit first. Set `max_tokens` (`maxTokens` in Java and PHP, `MaxTokens` in C# and Go) to at least 1,024, and use a model that returns this structured outputs stop reason, which is available on models later than Claude 5.5. The Claude API bills the test like any other request.

Coverage is limited. Streamed or not, `content` holds only thinking or is empty, so cut-short JSON and strict tool calls go untested. Recursive schemas aren't supported, so use this one only for this test.